A project that had no active scan schedule in the earlier version of Claude Security came into the new experience paused. Starting it again means turning on continuous monitoring, in which Claude goes through all of the project's code and continues to review it, with charges at token cost. Two kinds of people can do this in the Enterprise-plan beta, as long as they have access to the repository: the owner and anyone holding the Full role on the project. The button they click is "Resume scans."